**Q: Our agent has months of notes saved in memory stores. Do we lose access if its tools start running on our own hardware?**

That depends on the platform you use for Claude Managed Agents (beta). In general, memory stores carry over when you switch from a cloud environment (Anthropic runs the sandbox) to a self-hosted sandbox (you run it). Your worker, the program that executes the agent's tool calls, downloads them to `/mnt/memory/` and syncs them.

Two platforms are exceptions: Claude Platform on AWS and Claude Models on Google Cloud (Anthropic managed). There, memory stores are usable only by sessions in a cloud environment, so they don't follow you to a self-hosted sandbox. If you're on either one and the agent relies on those notes, keep its sessions in a cloud environment.